"Calls that fail with a key from any organization" is a documented category of Claude API calls for `limited` sandboxes in Claude Managed Agents (beta). Every sandbox call in this category has to be moved out. That holds when the call still works, and it holds when the key belongs to a trusted organization, one whose credentials you allow in your sandboxes. Your list of calls to move has a second source as well: each call that uses another organization's key, again whether or not it currently succeeds.